A `read:analytics` key at the parent organization level reports usage and cost across the parent organization. It is available only with Centralized Management, and the parent needs at least one organization on the Claude Enterprise plan. A parent organization owner or admin creates it on the API keys page of admin.claude.com (https://admin.claude.com/api-keys), under **Identity and access**: click **Create key**, name the key, and select `read:analytics`.